**Four attributes that describe a custom tool**

Giving a Managed Agents agent on Amazon Bedrock a tool of your own involves up to four optional settings: what the tool is called (`name`), what it does (`description`), which input parameters it expects (`input_schema`) and how its calls are permitted (`permission_policy`). The Anthropic Terraform provider groups these in a `tools.custom` entry of the `anthropic_beta_bedrock_agent` resource. The example below sets two of the four.

```terraform
tools = [{
  custom = {
    name        = "get_weather"
    description = "Returns the weather for a city."
  }
}]
```